# Decision Guide: Which Claude Personalization Feature Fits?

Claude can be personalized through Instructions for Claude (also called profile instructions), project instructions and skills. Each serves a different purpose, so begin with what you are trying to change.

**Should the guidance affect all of your interactions with Claude?** Use profile instructions. They are the account-wide option.

**Is the guidance or context tied to one particular project?** Use project instructions. They are the right place when you want to:

- supply context specific to that project
- lay down guidelines for a particular workflow
- state the requirements for a specific set of tasks
- define a role or perspective for Claude to adopt within the project

Projects are open to all users, including people with free Claude accounts. Free users can create a maximum of five projects.

**Do you want to customize how Claude formats and delivers its responses?** Use skills. Choose a skill when you want to:

- adjust the tone and format of responses
- apply communication patterns drawn from your own writing or preferences
- add specialized capabilities for particular tasks or topics

## Sample needs

| Need | Feature |
|---|---|
| Claude should know, in every conversation, the terms you commonly use | Instructions for Claude |
| Claude should act as an editor for one book manuscript | Project instructions |
| Claude should follow set guidelines for one team's review workflow | Project instructions |
| Claude should write in patterns based on your own prose | Skills |
| Claude should change the tone and layout of its answers | Skills |